Before her first on-call week at a food delivery startup, Amara wants Claude to look at the team's PagerDuty alerts from Slack. She doesn't know who set up the channel or which tools are linked to it, and she was about to message three former owners to find out.

Claude Tag can answer that itself. In the channel, she posts:

```text
@Claude what can you access from this channel?
```

This checks which connections the channel has. For watching dashboards and investigating alerts, the one to look for is Monitoring, with tools such as Datadog, Sentry or PagerDuty. It is required, because it lets Claude read dashboards and alert state.

If the channel is missing that connection, an admin can add it. Amara then asks an admin once, naming the specific connection she needs.